**`helper.conf` for the Claude API**

`helper.conf` configures spiffe-helper, the sidecar that fetches and refreshes JWT-SVIDs (signed workload identity tokens) from SPIRE Agent. `agent_address` gives the agent socket, and `cert_dir` is the directory under which the token file is written. Each `jwt_svids` item sets the audience and file name. `daemon_mode = true` spells out the default. For Workload Identity Federation with the Claude API, the file looks like this:

```text
agent_address = "/run/spire/sockets/agent.sock"
cert_dir      = "/var/run/secrets/anthropic.com"
daemon_mode   = true

jwt_svids = [{
    jwt_audience       = "https://api.anthropic.com"
    jwt_svid_file_name = "token"
}]
```